A bookkeeping product runs month-end reconciliation as a multistep run. Its backend finishes a slow ledger lookup that the agent requested, sends the result, and gets a 400 response. The step that asked for the lookup had already finished successfully.

The cause lies in how workflow runs work with async tools in Claude Managed Agents (beta, header `managed-agents-2026-04-01`). When the server accepts the result of a run's thread, it ends that thread's scripts and closes their calls. The ledger lookup was one of those calls. A result that you send for such a call can return 400 once the server has archived the thread.

The backend should expect this response for late results on a run's thread. The reconciliation step's own result was accepted, and the lookup's call was closed when that happened.